**When the customer never stated a commercial term**

If a request says nothing about freight, or about payment, packaging or liability, Claude quotes that term at the plant's standard and writes the assumption down where it can be seen. A term the customer did state is flagged when it conflicts with the plant's own. Both cases are recorded on the assumptions and exclusions list that `quote-build`, a skill in Anthropic's Claude for Manufacturing plugin, requires. According to the skill, the list is the plant's protection once expectations diverge, and it is "the section everyone skips."